Resubmitting identical export headers for Cowork's OpenTelemetry monitoring export is logged in the Claude Compliance API the same way as entering new ones, since every non-empty submission counts as `"set"`:

```json
{
  "type": "org_cowork_otlp_settings_updated",
  "otlp_headers_change": "set"
}
```

The activity excerpted above never reveals the header values themselves. The other possible values, `"cleared"`, `"unspecified"` and null, go in the same optional field, `otlp_headers_change`.